One documented attribute is enough to change the layout of a whole class body in the Anthropic SDK for Python. From that point all attributes are separated by blank lines, including the ones without a docstring:

```python
max_retries: int = DEFAULT_MAX_RETRIES
"""How many times a failed request is retried."""

timeout: float | None = None
```

Where no attribute carries a docstring, the declarations sit on consecutive lines with nothing between them. The repository's contributor guide, `CLAUDE.md`, sums this up as "Attribute docstrings decide the spacing."